**Q: Non-promptable offering, Claude Platform. Who needs an eligibility check for EFS?**

Only one group does: end customers (your own customers) who store their own safety data and review their own Safety Cases. Those customers must be eligible. Apart from that condition, a non-promptable offering on Claude Platform can serve all of its end customers with Enterprise Frontier Safeguards (EFS).

This is broader than the promptable case, where EFS is limited to eligible end customers. It also holds specifically on Claude Platform. If the non-promptable offering runs on a cloud platform, including Claude Platform on AWS, ask your account team which requirements apply before you create any user profiles.